Four of the five grading results in Claude Managed Agents (beta) are terminal for an outcome (a rubric-scored task): `satisfied`, `max_iterations_reached`, `failed` and `interrupted`. The remaining one leads to another round of work on the artifact. A Python client that chains outcomes one at a time should hold the next `user.define_outcome` while that value keeps appearing. Here the event is a parsed JSON dict:

```python
def loop_continues(event):
    return (
        event["type"] == "span.outcome_evaluation_end"
        and event["result"] == "needs_revision"
    )
```

That non-terminal value on `span.outcome_evaluation_end` is `needs_revision`.